**Worked example: delegating a task with Claude Tag**

Consider a hypothetical software team whose company is an Anthropic Enterprise customer. Enterprise is one of the two account types, along with Team, for which Anthropic made Claude Tag available in beta on June 23, 2026. Anthropic introduced the product as a new way for teams to work with Claude, with Slack as the starting point.

Before anyone delegates work, the company's admin does the setup that Anthropic assigns to admins. She pairs Claude Tag with the company's Slack workspace, grants it access to tools, and sets a monthly spend limit. Claude is given access to the team's project channel.

A developer in that channel has a task he wants handled while he finishes something else. He writes a message describing it, tags @Claude, and returns to his own work. He does not need to be the admin to do this, because anyone in a channel that Claude has been given access to can tag @Claude and delegate a task. A designer in the same channel can do the same with a task of her own.

Two capabilities that Anthropic describes for Claude Tag apply here. Claude remembers relevant context from the Slack channels it is in, which in this case includes the project channel. Claude can also plan tasks for later.